A debate-practice app streams Claude's rebuttals to students, and the team wants the reasoning behind each rebuttal to appear as well. In testing with Claude Sonnet 5.6, the reasoning area stays empty for a while and fills only later. Someone files a bug against the streaming code.

That timing is expected. The Claude Messages API can stream a thinking summary, a readable account of Claude's reasoning requested like this:

```python
thinking={"type": "adaptive", "display": "summarized"}
```

On Claude Opus 5.6 and Claude Sonnet 5.6, however, the summary arrives after the reasoning ends. With those two models it can't act as a running commentary during the wait.

The team can keep the streamed summary as an explanation that students read once it arrives. To fill the earlier gap, the app can use thinking titles, which show a short status line while Claude thinks.